**Migrating a Java service to the Claude SDK v3. Which imports change for a models listing that carries a beta?**

Point them at `com.anthropic.models.beta.models`. For API version `2026-10-21`, `ModelRetrieveParams` and `ModelListParams` in `com.anthropic.models.models` have lost `betas()`, and their builders have lost `betas` and `addBeta`. The beta package has classes with identical names, including `ModelListPage`, and `client.beta().models()` works with those:

```java
import com.anthropic.models.beta.models.ModelListPage;
import com.anthropic.models.beta.models.ModelListParams;

ModelListPage page = client.beta().models().list(ModelListParams.builder()
    .addBeta(beta)
    .build());
```

Compared with the old code, the imports gain `.beta` and `client.models()` becomes `client.beta().models()`. The builder chain reads the same as before. The beta methods return `BetaModelInfo` where the non-beta ones return `ModelInfo`.